Claude Duet is an Anthropic app where Claude works as a proactive agent, using a virtual machine with its own browser. In the article introducing it, Anthropic described a 1Password feature as "coming soon". With the user's permission, Claude Duet will be able to sign in to sites with logins that the user has saved in 1Password.